The design mockup for a homeowners' association app shows a clean card titled "What your bylaws say," filled by Claude through the Claude API. Nothing on the card tells residents where the text came from, and a board member asks what happens if someone acts on a wrong line.

Errors in legal summaries could lead to legal liability for the organization or its clients. Two actions belong in the plan before deployment. The team should first understand the legal implications of errors in its summaries. It should then provide disclaimers or legal notices that make two points clear: the summaries are generated by AI, and they should be reviewed by legal professionals.

For this app, the developer could add a line to the card such as "This summary was generated by AI and should be reviewed by a legal professional."